A developer building a recipe app in Java wants Claude to return each recipe as an object, but her `Recipe` class also holds an internal cache key that Claude has no reason to fill in. She was about to write a second, trimmed-down class just for the request.

Structured outputs in the Claude Java SDK make the extra class unnecessary. Passing a class to `outputConfig(Class<T>)` makes the SDK derive a JSON schema, the description of the JSON that Claude returns. By default the schema contains every property backed by a `public` field or a `public` getter method, and non-`public` fields and getters are left out.

```java
static class Recipe {
    public String title;      // in the schema
    public int servings;      // in the schema
    private String cacheKey;  // no public getter, so excluded
}
```

When visibility alone gives the wrong set of properties, Jackson annotations change what the schema includes.